**Building a research bot that looks things up online and crunches numbers in Claude's sandbox. Any costs beyond tokens?**

Expect them for both features. The Claude API web search tool is charged per search performed, in addition to the input and output tokens of the request. The code execution tool, which runs Python and Bash code in a sandboxed container, is another server tool with its own usage-based rates on top of tokens. Both run on Anthropic's infrastructure with no handler code in your application. This Python SDK request enables web search, so each search that it performs adds a charge:

```python
client = anthropic.Anthropic()
response = client.messages.create(
    model="claude-opus-5-6",
    max_tokens=4096,
    tools=[{"type": "web_search_20260209", "name": "web_search"}],
    messages=[{"role": "user", "content": "What is the latest on the Mars rover?"}],
)
```